**Q: Where do I download the local Microsoft 365 connector for Claude Desktop? I can't find a way to add it in my settings.**

There is nothing to download. In Claude Desktop on 3P, the local Microsoft 365 connector's server ships as part of the app, so the device needs no other installation.

You can't find an option to add it because the connector activates only from managed configuration, meaning settings that your organization's admin deploys. Users cannot add it themselves. Ask your admin to configure it. After the configuration is deployed, the connector appears on the **Plugins** page in Claude Desktop under **From your organization**, and selecting **Add** there starts your sign-in to Microsoft.